**Why doesn't Claude know how my team does things?**

*Question:* So I asked Claude to "write the weekly update in our usual style" and what came back looked nothing like what we send out. I figured it would have some idea of how my company works. Did I miss something?

*Answer:* Claude doesn't have any context about you, your task, or your organization. Anthropic compares it to a newly-hired contractor, and someone who has just been hired wouldn't know what "our usual style" means either.

The missing background has to come from your prompt. Tell Claude who reads the weekly update, which topics it covers, and what tone and length your team expects. Plain conversational English works for this, provided the instructions are very specific about exactly what you want.